**Why a second repository can show `Diff unavailable`**

A repository's own settings can make git launch other programs. For that reason, Claude Code's changes pane invokes git directly in just one place, the repository where the session began, and asks `$.vcs.diff` for the rest. Refusals are possible there: an untrusted repository is one example, when it has unusual settings or when commands are sandboxed. In that event the pane displays `Diff unavailable` along with the reason. The plugin making this split is the `diff` mod, which provides `/diff`.